**Why Claude Code searches on demand**

Claude Code searches a codebase and reads files on demand, and Anthropic finds this more effective and more flexible than full codebase indexing, which means building an index of the whole project. The reason Anthropic gives is that Claude Code is really good at knowing how to sift through a codebase and gather the context it needs on the fly.